An engineering manager at an insurance firm tests each new AI model once, writes down what it can't do, and treats that list as settled. He wonders whether he is missing something. Rahul Sengottuvelu, CTO of Ramp, offered a different way of looking in his Office Hours conversation with Boris Cherny, creator of Claude Code at Anthropic. According to Sengottuvelu, someone who watches the rate of change in models "as opposed to the current snapshot" begins "to see the pattern of rising intelligence and agency." By agency he meant the ability of models to do more things. He added that paying attention to the scaling itself had been very helpful for Ramp. For the manager, this means setting results from successive models side by side and reading the trend across them, instead of judging from one model's list of failures.